To narrow a competitor analysis in Anthropic's Marketing plugin, a user can pick focus areas, and leaving the choice blank means Claude is told to address every one of them. The choices are market presence and audience, recent announcements and news, content and thought leadership strategy, product and feature comparison, messaging and positioning, and pricing and packaging where that information is public. This optional input belongs to the competitive-brief skill.